**Practice case: a near miss during an Argo CD cleanup of the MCP tunnel stack**

*Situation.* A team runs the Claude Enterprise MCP tunnel stack through Argo CD and uses its own certificate authority (CA) for the tunnel's certificates. An engineer tidying the repository proposes to move the CA's Secret into the Application's manifests and to edit `tunnel.domain`. The chart values have never set `setup.skip`.

*Finding 1: the Secret move.* Two Secrets are in play. The setup component made one for the certificates, and it carries the Application's name. The other holds the team's CA. Once the second sits among the Application's manifests, a prune or cascading delete could remove it, so the move is rejected.

*Finding 2: the missing value.* With your own CA, the step after the first sync is to set this in the chart values and sync again:

```yaml
setup:
  skip: true
```

Until then, full syncs keep running the setup component, which has no means of checking the CA or the domain against the tunnel. A run that follows an edit to `tunnel.domain` or to the CA's Secret can therefore hand running pods a certificate that the tunnel doesn't trust.

*Finding 3: the domain edit.* A new tunnel ID or domain is a legitimate reason to let setup run once. The place for that run is the sync in the procedure that corrects a wrong MCP tunnel domain or ID. A new CA has a designated sync as well, inside the procedure for replacing your own CA.

*Outcome.* The team sets `setup.skip: true` and records the four occasions for a single full sync at `false`: a new CA, a new cluster, the loss of the Secret that setup created, and a new tunnel ID or domain. The value returns to `true` after each.